# Worked example: two Claude Code messages after a machine comes back

A developer leaves `claude remote-control` running in one terminal, so the machine is serving a Remote Control environment, and keeps an ordinary interactive Claude Code session in a second terminal. The machine then goes offline for a long stretch. On return, the first terminal shows:

```text
2 sessions ended while this machine was offline — the environment was cleaned up on the server and can't be resumed.
```

The server removed the environment because the machine was away long enough, and the leading number counts the sessions that ended with it. Neither session can be resumed. Claude Code has listed kept worktrees beneath the message in this case, so the developer collects the uncommitted work from them and then starts a fresh environment:

```bash
claude remote-control
```

The second terminal shows a different message, for an MCP server named `docs`:

```text
MCP server "docs" connection timed out. Your computer went to sleep or its clock changed while connecting.
```

Here a connection attempt timed out, and Claude Code noticed that the system clock leapt forward while the attempt was under way. Sleep and a clock set forward look the same to Claude Code, which is why the wording mentions both. This wording appears from v2.1.307 on.

Unlike the Remote Control sessions, this connection can simply be attempted again. The developer runs `/mcp`, selects `docs`, chooses **Reconnect**, and keeps the computer awake until the attempt completes. The server connects, so nothing needs fixing.